Rotating a Datadog key can be a single edit even when several Slack channels use it, provided the credential is defined in one spot. Channels can still differ in what Claude reaches: `#incidents` might combine `monitoring` with `github-write`, `#gtm-analytics` might have `data-readonly` alone, and `#platform-eng` might have the full trio. Claude Tag admins get this arrangement by splitting access by capability into several bundles and attaching the right mix to each channel.